Ninety days is the limit after which the watch list of AI laws in Anthropic's AI Governance plugin stops counting as current. Once its last-verified date is more than 90 days old, a skill reading it should tell the user when it was last verified and explain that the entries now serve only as a checklist of areas to search, not as a statement of current status. Checking that date is the first step a skill takes. This rule sits at the top of the AI Governance Currency Watch, the file `references/currency-watch.md` in `ai-governance-legal` within anthropics/claude-for-legal.